**Q: The summary from my Claude Managed Agents workflow run skips three of the files I supplied, yet the run finished as `completed`. How is that possible?**

One possible cause is failed agents. A workflow, the program your session's agent writes to run other agents, can handle an agent's failure instead of letting it end the run. When the program handles it, the run can still end `completed`, so that status doesn't prove every agent succeeded. Tell the session's agent to report what failed, so that gaps like this are named in its answer. You can also guide the agent on how a run does the work, including what the run does when an agent fails and how it splits the work among agents. Workflow runs are in beta.